**Five workspace roles on the Claude platform**

Five role strings are defined for workspaces in the Claude platform's Workspaces API. The admin role is `"workspace_admin"` and the billing role is `"workspace_billing"`. For developers there are `"workspace_developer"` and `"workspace_restricted_developer"`, and the last value is `"workspace_user"`. Taken together, these five strings are the complete list of values of the type named `WorkspaceRole`.